**Q: We tested our meeting delegate callbacks with Zoom's default UI on macOS and everything fired. Is that enough checking?**

Not by the guardrails in the Zoom plugin's macOS Join/Start Pattern, an example in the Meeting SDK skill of Anthropic's knowledge-work-plugins repository. One guardrail says: "Validate delegate callbacks under both default and custom UI." Testing under the default UI covers one of the two cases, and the callbacks also need validating under a custom UI.

Delegates show up in the pattern's attendee join flow as well. Its fourth step is to register the required meeting delegates before user interaction. So the pattern asks for two things with delegates: register them before the user interacts, and validate their callbacks in both UI modes.